AMG Capital (2021) is cited under "FTC §5 and dark patterns" in the claude-for-legal product-legal currency watch, a plugin file of fast-changing consumer protection law last verified on 2026-05-10. According to that file, AMG Capital established that §13(b) does not authorize monetary relief. The FTC must use §19 or administrative process instead, and the file notes that this changes the settlement calculus.